**Managed settings in Claude Code**

Managed settings are the mechanism Claude Code uses to enforce an organization's policy. They take precedence over a developer's local configuration, apart from a few security-sensitive exceptions, and they determine which tools, commands, servers, and network destinations Claude can reach. An administrator can deliver managed settings in three ways: from the Claude admin console, through the organization's mobile device management (MDM) system, or as a file placed on disk.